# Code review: a shell helper that disables a Claude API key

A teammate submitted this function for the beta Disable API Key endpoint:

```bash
disable_key() {
  API_KEY_ID="$1"
  curl https://api.anthropic.com/v1/organizations/api_keys/$API_KEY_ID/disable \
      -X POST \
      -H 'Content-Length: 0' \
      -H 'anthropic-version: 2026-10-21' \
      -H "Authorization: Bearer $ANTHROPIC_API_KEY" > /dev/null
}
```

**The request is right.** The method is POST, and the path matches `/v1/organizations/api_keys/{api_key_id}/disable`. Nothing goes in the body, which is why `Content-Length: 0` is sent. The bearer token comes from `ANTHROPIC_API_KEY`.

**Document the argument.** Add a comment saying that `$1` becomes `api_key_id`, the string ID of the key to turn off. A caller might otherwise pass the key's display name.

**The version header can stay.** This endpoint treats `anthropic-version` as an optional string, so the line isn't mandatory, and sending `2026-10-21` is valid.

**Stop discarding the output.** Redirecting to `/dev/null` loses the `BetaAPIKey` object that a successful call returns. That object holds `type` (always `"api_key"`), `id`, `name`, `key_type`, `status`, `created_at`, `expires_at`, `created_by`, `principal`, `scope` and `partial_key_hint`. Printing `id`, `name` and `status` would show the operator which key was affected.

**Surface failures.** The redirect also hides error bodies. Two errors are specific to this endpoint, `api_key_requester_unconfirmed` and `sandbox_egress_restricted`. Each arrives with HTTP status 403, and the code is found at `error.details.error_code`. Print that value when it is present, and keep a fallback branch, since the Claude API's general HTTP errors can occur here as well.